# Decision guide: Blast Radius or permission rules?

Blast Radius is a Claude Code mod (a plugin that hooks into Claude Code's behavior) that pauses risky shell commands and asks for Proceed or Cancel. Its README describes it as "a safety net, not a permission system." The questions below help decide whether it fits a need.

**Must the command never run?** Use Claude Code's permission rules, which give a hard block. Blast Radius holds a call without sandboxing it, and once you press Proceed the command executes exactly as written.

**Could the risky action arrive in an indirect form?** The mod looks at the text of the command and does not fully parse shell syntax. These forms are not caught:

- `$(...)`, aliases, `eval` and `bash -c "..."`
- `xargs rm` and `find -delete`
- scripts that call `rm`
- wrappers such as `timeout 5 rm`, `doas rm`, `time -p rm` or `env -i rm`

Reading the text also errs in the other direction: a few harmless commands are held, such as a commit whose message contains `; rm -rf`.

**Is the concern a file edit?** Blast Radius won't see it. Only the Bash tool is watched, and edits or calls to other tools go through without a hold.

**Will several risky calls come at once?** Holds happen one at a time. If a subagent makes a second risky call, that call waits until you have answered the first.

**Do you need vendor support?** The mod is shared as-is in the claude-code-playground repository. It is not an official Anthropic product, and no support or maintenance is implied.